**What Claude Code does before sign-in on Claude for Government**

Until a user signs in, Claude Code has not received the organization's Claude for Government settings. To have usage telemetry and error reporting to Anthropic, update checks, the release-notes download, and the official plugin marketplace's automatic setup disabled from the very first launch, the device itself carries the instruction. These functions remain disabled after sign-in as well. The combined effect comes from four required entries in the `env` block of the managed settings:

```json
"CLAUDE_CODE_DISABLE_NONESSENTIAL_TRAFFIC": "1",
"DISABLE_TELEMETRY": "1",
"DISABLE_ERROR_REPORTING": "1",
"CLAUDE_CODE_DISABLE_OFFICIAL_MARKETPLACE_AUTOINSTALL": "1"
```